**I'm picking storage for the journal in a production version of Claude's orchestration mode example. What requirements should it meet?**

Two properties matter. The store should survive process restarts, and it should remain safe when writers on multiple machines write to it concurrently.

The Python example journals its subagent runs to a local JSON file, wrapping each run in this call:

```python
return journaled(prompt, lambda: run_subagent(model, prompt))
```

A local file fits the example's deliberately small scope, and a harness for real workloads typically replaces it with a durable store that has both properties. Journaling as a pattern carries over to production unchanged, so the work is limited to making the storage underneath it more robust.